The opening theory of a case, covering each side's story, the pivot fact and an initial posture of `fight | settle | investigate | wait`, has to come from the lawyer when a matter enters Anthropic's litigation-legal plugin. The intake writes down the user's account and makes up none. Deciding the initial theory is listed among the things that the `/matter-intake` skill in the claude-for-legal repository does not do.